# The life of a connection in a Managed Agents async tools client

A turn in a Claude Managed Agents session can span several connections. A stream can drop, and the server can close it without an error after several minutes with no event. For a session created with `async_tools={"type": "enabled"}`, where tool calls stay open while the agent works, a Python client separates what happens once per turn from what happens on each connection.

Once per turn, the client lists the earlier `session.status_idle` events and marks them as handled, then posts `{"type": "user.message", "content": [{"type": "text", "text": text}]}` with `client.beta.sessions.events.send(session.id, events=[message])`. This design assumes a single turn in progress and a session created by the same process.

On each connection, it runs the body of this loop:

```python
while True:
    try:
        with client.beta.sessions.events.stream(session.id) as stream:
            history = [e for e in client.beta.sessions.events.list(session.id) if e.processed_at]
            for event in history:
                note_result(event)
            if any(handle(event) for event in itertools.chain(history, stream)):
                return
    except anthropic.APIError as error:
        if getattr(error, "status_code", None) in (400, 401, 403, 404):
            raise
    time.sleep(1)
```

`note_result` puts the ID of each answered call into a set named `closed`, and `handle` returns True when the turn ends. Since the first pass completes before any handling, an old call that has its result gets no second confirmation and no second run. Four status codes escape the loop; other API errors and early endings lead to a one-second pause and a new stream.

Replies are protected separately. Confirmations and custom tool results use `client.with_options(max_retries=100)`, because the call waits until an answer lands.

One gap remains. Replayed history can hold an unanswered call from a subagent thread that has since terminated, and this loop would start it. Following `session.thread_status_terminated` events lets the client discard such calls.